A marketing agency's founder, Leon, is the Primary Owner of its Claude Enterprise organization. He has changed every Claude security setting to match Anthropic's recommended value, and he wonders whether he can now write "certified" on the agency's website.

The page that he used doesn't support that claim. It is the security center, a page in Organization settings released in beta for Claude Enterprise on November 5, 2026. Anthropic states: "The security center is guidance, not a certification or a guarantee of compliance with any law or standard." What the page does is compare an organization's security settings for chat, Cowork, and Claude Code with Anthropic's configuration best practices. Leon can accurately say that he reviewed the agency's settings against those recommendations. Matching them doesn't make the agency certified, and it doesn't guarantee compliance with a law or standard.